The morning after a print shop switched its proofing assistant to Google Cloud Marketplace billing, stored IDs in its database stopped matching anything. The uploaded style sheets, the skills, last week's batches and an agent's resources all seemed to be gone.

Nothing was moved. Setting up Claude Models on Google Cloud (Anthropic managed), the Anthropic-operated Claude API reached through a Google Cloud project, creates a new Anthropic organization that is separate from the shop's earlier one. Files, skills, batches and Managed Agents resources stay in the old organization. The developer should treat the stored IDs as belonging there, and set up whatever the assistant needs in the new organization.

One more item belongs on the same list. If the assistant depends on a beta that is limited to selected organizations, the old organization's access doesn't count. The new organization needs the same access before that beta can be used.